"They only got one token and one key file. How bad can it be?" a product lead asks at a veterinary clinic software company, where Claude looks up appointment slots on a private server. The files came from the stack that runs the company's MCP tunnel in Claude Enterprise, the tunnel that routes requests to its MCP servers.

The exposure is serious. An intruder who holds the tunnel's connect token and a certificate's private key from the tunnel stack can run a proxy that Anthropic trusts, and can read the company's requests through it.

Claude Enterprise has a defined compromise response for this case: the tunnel is shut down and replaced. An Owner archives it under **Organization settings > Tunnels**, and the engineer stops the stack afterward. Archiving is permanent, so the connectors are added again later with new URLs.